An operations lead at a logistics firm is deciding whether to add a plugin to Claude and wants to know what its core piece actually does: where his notes would live, and whether he would be forced to hook up his mail.

In the Unpaid Intern plugin on the Claude marketplace, the first item under "What's included" is a component named `unpaid-intern`. Its listing says it "runs a portable second brain for knowledge work," made of two parts. The first is a plain-file workspace holding projects, decisions, follow-ups and meeting notes. The second is live reads of tools such as mail, chat, calendar and tracker, and these reads are optional. So his notes would sit in ordinary files, and he could leave mail unconnected and still have the workspace.